Optional property placement affects what structured outputs (Claude's schema-constrained output) return on Claude Mythos Preview and models with a version number of 5.5 or lower. These models write properties in the order the schema lists them, and they treat required and optional properties the same way in that sequence. Claude may pass over an optional property, and after it writes a later property it can't return to the skipped one, even when the input supplies a value for it. Any property that stays optional belongs after the required ones.